One tool call is waiting for a developer's reply, yet the runtime charge keeps growing. In Claude Managed Agents this happens when the agent still has other work under way, which holds the session in the metered `running` status. The feature behind it is async tools. In the ordinary case, a pause for the next message or a tool confirmation puts the session in `idle`, a status that the $0.08 USD per session-hour meter ignores.